Every Monday, an office manager copies spreadsheets from the shared Z: drive to her Windows desktop so that Cowork in Claude Desktop can process them, then copies the results back. When she once tried adding the network folder partway through a session, the app rejected it and told her to use the folder picker. Her company runs a third-party (3P) deployment.

Claude Desktop v1.25927.0 (2026-08-04) dealt with both problems for third-party deployments. It added support for mounting Windows mapped network drives into the Cowork sandbox, so shell commands and document processing can work with files on network drives. It also fixed the rejection of a mapped network-drive folder added mid-session. On that version she can add the Z: drive folder to Cowork, including during a session, instead of shuttling copies.